# Decision guide: which request option to set in the Anthropic PHP SDK

Request options tune how the Anthropic PHP SDK talks to the Claude API. They are built with `RequestOptions::with(...)` from the class `Anthropic\RequestOptions`. Match your situation to an entry below.

**A non-streaming request should give up sooner or wait longer.** Set `timeout`, in seconds. Without it, non-streaming requests time out after 10 minutes. For all requests, use `new Client(requestOptions: RequestOptions::with(timeout: 20))`. For a single call, pass `requestOptions: RequestOptions::with(timeout: 60)` to `$client->messages->create(...)`.

**A stream needs a different tolerance for silence.** Set `streamIdleTimeout`, also in seconds. It governs a stream that has already started, which by default fails after 5 minutes with no data. Like `timeout`, it can go on the client or on an individual request.

**You want streams carried by an HTTP client of your choice.** Set `streamingTransporter` to a streaming-capable client that follows PSR-18, a PHP HTTP client standard:

```php
use Anthropic\RequestOptions;
use GuzzleHttp\Client as GuzzleClient;

$myStreamingClient = new GuzzleClient(['stream' => true]);
$client = new Client(
    requestOptions: RequestOptions::with(streamingTransporter: $myStreamingClient),
);
```

**You are considering a hand-written retry loop.** Check the built-in behavior first. By default the SDK makes three attempts in all, the original plus up to two retries, for timeouts, connection errors, 5xx server errors, 429 Too Many Requests, 409 Conflict and 408 Request Timeout. Timeouts being on that list matters when choosing `timeout`, because a request that times out can be attempted again.